**Q: I assumed BioMedCore in the Amass Connector was just PubMed papers. Am I missing anything?**

You are missing the conference material. According to the Amass Connector's listing in the Claude marketplace, BioMedCore contains two kinds of content: peer-reviewed publications from PubMed/PMC, and conference abstracts from society meetings. Together they come to 43M+ records. BioMedCore is one of six datasets, which Amass calls Cores, and its 43M+ figure is the largest given for any of them. A literature review run through the connector can therefore draw on meeting abstracts as well as journal articles, using the tools `search_amass_biomedcore_records` and `get_amass_biomedcore_record`.